The Cardboard app in Claude starts from a description. A user says what video they want, and Cardboard, an AI video editor, builds an edit from the material supplied. That material can be clips, photos, recordings or a link. According to Cardboard's Claude marketplace listing, the resulting edit can be watched, changed and exported right in the chat.